Filling in a runbook for a car-wash franchise's review-reply tool, an on-call engineer reaches two blank cells: how long a Claude call may wait, and how many extra attempts follow a failure. Nobody on the team ever configured either value.

An unconfigured Anthropic Python SDK client still has both. Its request timeout is 10 minutes, and it makes 2 automatic retries. Those retries use exponential backoff and apply to connection errors and to status codes 408, 409, 429 and 500 or above. A timed-out request is retried as well, and the SDK reports a timeout as `anthropic.APITimeoutError`.

The `timeout` setting changes the first number (a float counts seconds), and `max_retries` changes the second:

```python
import anthropic

client = anthropic.Anthropic(timeout=20.0, max_retries=5)
```